**Three teams share our Claude API organization, each in its own workspace. Can I add my own restrictions for one team, or is everything decided by Anthropic?**

You can add your own. Limits on the Claude API come from two places. Service-configured limits are the ones the API itself enforces, and they operate at the organization level, so they cover the organization that all three teams belong to. User-configurable limits are the ones you set, and you can set them for your organization's workspaces. To put a restriction on one team, configure a limit on that team's workspace. The organization-level limits stay in force alongside whatever you set there.